`agent_toolset_20260401` is an entry type for the `tools` array of a Claude Managed Agents agent. It accepts a `default_config`, such as `{ permission_policy: { type: "auto" } }`, and a `configs` list that holds settings for individual tools identified by `name`. This TypeScript fragment belongs in the argument to the beta method `client.beta.agents.create()` and disables both web tools:

```ts
tools: [
  {
    type: "agent_toolset_20260401",
    default_config: { permission_policy: { type: "auto" } },
    configs: [
      { name: "web_fetch", enabled: false },
      { name: "web_search", enabled: false },
    ],
  },
],
```